# Comparing GitLab Duo Agent Platform and GitLab Orbit

GitLab's Claude Marketplace listing names two components that work with Claude-powered AI agents. They do different jobs, and the table sets out what the listing claims for each.

| | GitLab Duo Agent Platform | GitLab Orbit |
|---|---|---|
| Role | Lets teams orchestrate Claude-powered AI agents | Gives agents real lifecycle context |
| Coverage | The full software lifecycle | A map of code, work items, pipelines and deployments |
| Stated effect | Teams can coordinate agents across the lifecycle | Agents act on context instead of guesswork, which the listing says means less rework |

A short way to separate them is that Duo Agent Platform concerns directing the agents, while Orbit concerns what the agents know about the project when they act.

The listing also makes claims for GitLab as a whole. One is about the kind of help available. GitLab is said to provide AI assistance across the full SDLC (software development lifecycle), from planning through deployment. The examples given are turning work items into merge requests in minutes, getting inline code reviews at scale, and diagnosing and fixing failed pipelines. A merge request is a proposed code change submitted for review and merging.

Another claim is about oversight. Each agent action in GitLab, the listing says, carries an identity, a policy path and an audit record. These three are there so that platform and security teams can see what agents do, attribute it and control it.